Prerelease software that might not suit production use, and whose endpoints, parameters, and behavior can all shift before the beta ends: a team planning to ship "Sign in with Claude" or "Link your Claude organization" is building on software of that kind. The team's use of it falls under its own agreement with Anthropic (the Commercial Terms of Service, for instance) together with the Service Specific Terms. Anthropic's name for this category is Beta Service, and Claude Platform OAuth belongs to it.